While tidying her laptop after setting up agents for a property-listing site, Dana finds two leftover files from the proxy install, a certificate and a private key. She considers dropping both in the team's shared drive in case someone needs them later.

The key should be deleted instead. On Kubernetes, the egress gateway of self-hosted Claude Managed Agents, `cma-egress`, uses a certificate authority that you create with OpenSSL. The file `egress-ca.key` is that authority's private key, and anyone who holds it can impersonate any website to your sandboxes.

The order matters. First the pair goes into the cluster as a TLS Secret:

```bash
kubectl -n cma create secret tls cma-egress-ca --cert=egress-ca.crt --key=egress-ca.key
```

After the setup step's Secrets and ConfigMap exist, Dana deletes `egress-ca.key`. She also notes the expiry for renewal: the certificate is created with `-days 825` and is valid for 825 days.